A platform engineer keeps shared agent definitions in a separate repository and adds it to his Claude Code session with `--add-dir`. He once accepted the trust dialog for the parent directory that holds all his repositories, so he assumes everything below it is covered. Yet when a stopped teammate in his agent team is resumed, it ignores its custom instructions.

Claude Code checks for saved trust on the folder that the teammate's subagent definition file came from. If none is saved, the resumed teammate runs with only the team-essential tools and no custom instructions. The check covers definitions in the `.claude/agents/` directory of the project and in that of any `--add-dir` directory. Accepting the trust dialog for a parent folder does not satisfy it, so the engineer has to trust the folder that contains the definition itself.